**Q: I want to hand Claude Sonnet 4.6 some screenshots plus a pile of logs and get an annotated picture back. With a million-token window, I guess the reply can be a million tokens too?**

Sending screenshots and logs works, because Claude Sonnet 4.6 accepts text and images as input. Getting a picture back does not: the output of Claude Sonnet 4.6 is text, so ask for a written description of the annotations instead.

The two size limits are also separate numbers. Claude Sonnet 4.6 has a context window of 1M tokens, but its max output, the longest response it can generate, is 128K tokens on the synchronous Messages API. Only the Message Batches API goes higher, up to 300K output tokens in beta with the `output-300k-2026-03-24` beta header.